**Would the viewer role let our team lead look around the Claude Console for Claude Models on Google Cloud (Anthropic managed)? And can I script administration with the Admin API?**

The viewer role won't open it. The predefined IAM roles are `roles/claude.admin`, `roles/claude.user` and `roles/claude.viewer`, and among them only `roles/claude.admin` can open the Claude Console. The way in is through the Google Cloud console. A developer without Console access has to ask someone who has it for values such as the workspace ID.

For scripting, most of the Admin API is not offered on Claude Models on Google Cloud (Anthropic managed), so check each operation before you build on it. Where a task can be done either in the Console or through the API or the `ant` CLI, prefer the API or `ant`.